Renata runs engineering at a small budgeting-app company whose product relies on Plaid. Her team keeps an eye on that integration by hand, and she wonders whether anything in the Claude ecosystem is aimed at this job. Browsing the Claude marketplace on claude.com, she finds a plugin called Plaid Developer Tools. Its listing describes its purpose in one line: "Monitor, debug, and optimize your Plaid integration."

Those three verbs match her team's needs: watching how the integration performs, tracking down problems, and improving it. The listing is at claude.com/marketplace/plugins/plaid and has an "Add to Claude" button, which opens in a new tab. It also says the plugin lets developers build agents that fetch Plaid Link conversion insights, usage metrics, and Item diagnostics using the Anthropic API.